Two co-founders disagree over lunch. One says automating their transaction handling will let them move faster; the other insists that going faster always lowers standards. They want a real company's numbers rather than another round of opinions.

Anthropic's November 2025 article "Building AI agents for startups" uses Brex for precisely this argument. According to the article, Brex hit 94% compliance rates compared to the 70% industry standard, while automating 75% of transactions and saving customers $56.5M annually. The example sits in the article's discussion of the speed versus quality tradeoff, where shipping too fast hurts quality and chasing perfection lets competitors pull ahead. Anthropic's claim is that AI agents break this tradeoff by maintaining high standards while dramatically accelerating execution, and Brex's figures show high automation alongside above-standard compliance.